**Does effort only change the bill, or response time too?**

Both. On the Claude Platform, effort is a level you choose for a request, and it trades intelligence for latency and cost. The trade happens inside a single model, so no model switch is involved.

The intelligence you give up can be measured. In Anthropic's internal benchmark of 134 repository coding tasks, run October 21 to 23, 2026 on Claude Managed Agents, Claude Opus 5.5 passed 72.1% of attempts at `medium` effort, its default, for $4.78 per attempt. At `low`, Claude Opus 5.5 passed 63.0% for $1.84 per attempt. Lower effort is worth trying when costs are too high and quality is already fine.